# Code review: an incremental sync script for an MCP Registry aggregator

This bash script refreshes an aggregator's local copy of the Model Context Protocol (MCP) Registry, which is in preview and may see breaking changes or data resets before general availability. The checkpoint file stores the timestamp from which the next sync starts.

```bash
BASE="https://registry.modelcontextprotocol.io/v0.1/servers"
since=$(cat checkpoint.txt)
date -u +%Y-%m-%dT%H:%M:%S.000Z > checkpoint.txt

curl "$BASE?updated_since=$since" > page1.json
cursor=$(jq -r '.metadata.nextCursor' page1.json)
curl "$BASE?cursor=$cursor" > page2.json
```

**What is right.** After the initial paginated download, later syncs should use `updated_since` instead of fetching the whole registry again, and this script does. The parameter takes an RFC 3339 date-time, such as `2025-10-23T00:00:00.000Z`, and limits results to servers updated since then.

**The checkpoint is written too early.** Save it only after every page has been applied successfully.

**The second request drops the timestamp.** Keep the same `updated_since` value while following cursors, and follow every `nextCursor`, not just the first:

```bash
curl --compressed "$BASE?updated_since=$since&cursor=$cursor"
```

**The sync windows do not overlap.** Leave a small overlap between windows and deduplicate by server name and version, so that retries and timestamp boundaries lose no updates.

**Compression and retries are missing.** Add `--compressed` so that curl negotiates and decodes compression. A failed or rate-limited request should be retried with backoff, never answered by launching concurrent full downloads.

**Check the step that loads these files.** Incremental results include deleted servers, and those status changes must reach the local copy too. Persist the pages locally so that user requests never trigger a full crawl.